**How to put limits on a new staging workspace in the Claude Console**

Suppose you have just created a workspace named "Staging" to keep pre-production Claude API traffic apart from production. Each workspace can carry its own spend limit and rate limits, which guard against overuse and help share resources fairly. These settings work in one direction only: they can hold Staging below the organization's limits, and they cannot lift those limits.

**Step 1: cap monthly spending.**
1. Go to `platform.claude.com/spending/spend-limits`.
2. Under **Workspace limits**, pick Staging from the dropdown menu.
3. Next to **Monthly spend limit**, click **Set limit** or **Adjust limit**.

**Step 2: add an email alert, if your billing allows it.** Organizations that Anthropic bills directly can be emailed when spending reaches an amount they choose. On the same Spend limits page, click **Add notification** or **Edit** beside **Email notifications**.

**Step 3: restrict throughput.** A rate limit governs requests per minute, input tokens per minute or output tokens per minute.
1. Go to `platform.claude.com/spending/rate-limits`.
2. Choose Staging in the **Workspace** dropdown menu.
3. Click **Edit** next to the model you want to limit.

**If you repeat Step 1 for the default workspace.** Every organization has one default workspace. On Claude Models on Google Cloud (Anthropic managed) and on Claude Platform on AWS, a spend limit is not available for it.